**Setting up Claude Code from Slack**

Claude Code can be used from Slack after a short setup, as Anthropic outlined on December 8, 2025. The Claude app must be installed in the Slack workspace via the Slack App Marketplace. Once it is installed, the user authenticates with their Claude account and starts mentioning @Claude for coding tasks. Access to Claude Code on the web is required for Claude to route coding tasks.